**Q: Do I have to write a JSON schema for every browser action, navigate and click and so on, before Claude can use them?**

No schemas are needed. The browser use tool is an Anthropic-defined client toolset, so a single `browser_toolset_20260801` entry in `tools`, with no `name`, gives Claude 27 member tools (individual actions) by default. Other tools can optionally sit beside it in the same request. The second ingredient is a user prompt that calls for working with webpages. With the Python SDK:

```python
client = anthropic.Anthropic()

response = client.messages.create(
    model="claude-opus-5-6",
    max_tokens=2048,
    tools=[{"type": "browser_toolset_20260801"}],
    messages=[
        {
            "role": "user",
            "content": "Open example.com/docs and tell me how to get started.",
        }
    ],
)
```

This request begins the loop. Your application then runs the returned calls against its own browser and sends back the results.